Model retirement is a regular part of how Anthropic manages Claude. Anthropic retires older models as it launches safer and more capable ones, so no older model should be assumed to remain available indefinitely. Developers calling Claude, including those who use Claude Models on Google Cloud (Anthropic managed), can see what has been deprecated and which replacements are recommended at https://platform.claude.com/docs/en/about-claude/model-deprecations.